Carla maintains the CI tooling for a large monorepo and has been guessing how many processes a Claude Code session spawns while compiling. She wants a real figure before setting any cap.

In a Claude Code self-hosted environment (public beta on Team and Enterprise plans), the runner's cgroup directory on the host holds the answer. She runs one session through a representative build on an isolated runner, then takes the process and thread peak from that directory in one of two ways.

If the directory contains `pids.peak`, she reads it once the build has finished. Some hosts have no such file. There she reads `pids.current` once a second while the build runs and keeps the highest number seen. That sampled figure should be treated as a low estimate, because any spike that rises and falls between two reads is missed.